**`BetaComplianceReviewCaseAction`**

`BetaComplianceReviewCaseAction` is a type in the Claude platform's beta Compliance API. It describes an action that Anthropic took, either on the flagged traffic or because of the review case. It is a union of three types: a refusal action, a warning letter action and an organization banned action. Clients should accept a type that they don't know, since new types can appear.

```
BetaComplianceReviewCaseAction =
  BetaComplianceReviewRefusalAction
  or BetaComplianceReviewWarningLetterAction
  or BetaComplianceReviewOrganizationBannedAction
```